Claude's Team and Enterprise plans do not allow users to share chats publicly. On these plans, the default audience for a shared chat is limited to other members of the same organization. An admin can widen this by allowing users to invite specific people from outside the organization, which is an invitation to named individuals rather than an open public link.